The upload form in a municipal permits tool rejects labels over 64 characters, refuses duplicates, and will not submit with the label box empty. Clerks want longer, more descriptive names for the instruction folders they send to Claude.

The first two rules mirror `display_title`, the label field of the Skills API under the `skills-2025-10-02` beta header: at most 64 characters and unique per workspace. Without the header, the label of an Agent Skill is `display_name`. It accepts up to 255 characters, and two Skills may share one. It can also be left out, in which case it is derived from the `name` in the Skill's `SKILL.md`.

Once the tool drops the header and renames the field in its code, the form can raise its limit to 255, allow repeats, and make the box optional.